**Can I copy the tool-calling line from the Claude Cookbook tool evaluation notebook straight into my production agent?**

You shouldn't. The Python "Tool evaluation" notebook in the Claude Cookbook (September 10, 2025) runs the tool that Claude asked for with Python's `eval`:

```python
tool_response = eval(f"{tool_name}(**tool_use.input)")
```

In that line `tool_use` is the tool call block from Claude's response, `tool_name` is its `name`, and `tool_use.input` supplies the keyword arguments. A comment in the notebook says that `eval` is used for demonstration purposes, to call tool functions dynamically, and that production code should use a safer dispatch mechanism. The alternative it names is a dictionary of functions, in which you look up the function to call instead of evaluating a string.